Forty modules in a hotel-booking assistant call Claude from Python. The engineer upgrading the client library has built a list of lines to change by text search, and he worries that the search missed some.

A type checker gives him a second opinion. Almost every edit needed to move the `anthropic` Python SDK from 0.x to 1.x is mechanical, and a type checker such as `pyright` or `mypy` flags nearly all of them. The condition is that 1.x is already installed in the environment being checked.

He installs 1.x, runs `pyright` or `mypy` over the project, and compares the reported errors with his list of call sites. Because the checker catches nearly all edits and can miss a few, he keeps the search list too and reruns those searches at the end as verification.